# Questions and answers: custom tool results as an input channel

A custom tool in Claude Managed Agents (beta) is one your application executes, returning a result to the session. That result's text has effects beyond the call itself.

**Can a result give `web_fetch` a new URL?**
Yes. `web_fetch` opens only URLs that appeared through accepted sources, and a directly called custom tool's result is accepted unless it is marked `is_error: true`.

**What changes with async tools?**
Custom tools are then invoked from scripts. A URL in the result becomes eligible only once Claude has read that the script ended and has afterward written the complete URL in a message or a later script. Error-marked results stay excluded. A tool that simply repeats what the script passed in still qualifies.

**What about URLs shared between agents?**
In a multiagent session, the test is how the URL reached the sending agent: it must have come through an accepted source. A direct call's result passes that test even if Claude authored its text, for instance through a tool that returns its own input.

**Can a result affect permission decisions?**
It can under `auto`, the `permission_policy` in which the server evaluates each call. `auto` can read earlier tool results, and their text can influence a later evaluation. It also takes `user.message` text and the description in a `user.define_outcome` event as your instruction, with relayed end-user text counted the same way.

**Which policy should a custom tool have?**
The default, `always_allow`, forwards all calls to your application with no check. `auto` is the recommended replacement. Pick `always_ask`, which holds calls for approval, if the tool's effects cannot be undone or if relayed end-user text alone should not make it run.

**Who makes sure only allowed calls run?**
Your application performs the execution, so it should run only allowed calls.